Kwame administers the gateway through which his university's agents reach their Model Context Protocol (MCP) servers. He wants checks to run at that gateway, alongside its routing rules, and he is unsure which community group considers how such checks fit with gateways and with the way messages are delivered.

The MCP Interceptors Working Group handles interceptors, the planned validators and mutators for agent context, and it coordinates with two related groups. With the Gateways IG it works on gateway-based interceptor patterns and shared concerns around routing, policy, and observability, because gateways are a key deployment model for interceptors. With the Transports WG it coordinates on transport-level interception points, since interceptors operate on MCP message flows whose delivery behavior depends on the transport. Kwame's gateway question touches the first pairing, and his delivery question touches the second.